A computer science student is adding text messages to a video study-group project. Before writing any markup, she wants to know what one message looks like and what her component has to remember.

The React `Chat` example in the partner-built Zoom plugin (anthropics/knowledge-work-plugins repository), written for the Zoom Video SDK for Web, describes a message with a `ChatMessage` interface:

```typescript
interface ChatMessage {
  id: string;
  message: string;
  sender: { userId: number; name: string };
  timestamp: number;
  isPrivate: boolean;
}
```

The component keeps five pieces of state: the messages, the input value, the privilege (what chat the host allows), the receivers (people who can be messaged) and the selected receiver.

```typescript
const [messages, setMessages] = useState<ChatMessage[]>([]);
const [inputValue, setInputValue] = useState('');
const [privilege, setPrivilege] = useState<ChatPrivilege>(ChatPrivilege.All);
const [receivers, setReceivers] = useState<any[]>([]);
const [selectedReceiver, setSelectedReceiver] = useState<number | null>(null);
```

The privilege starts as `ChatPrivilege.All`. The selected receiver starts as null, which the component treats as sending to everyone.